**Q: Ruby doesn't enforce types, so adding runtime checks to anthropic-sdk-ruby counts as good practice, right?**

Its REVIEW.md says otherwise. Where the code could go on without it, reviewers report as Important a new runtime check of an API response (a model's tool input included) or a new runtime type check of input the caller's types cover, even in a language that doesn't enforce them. A clearer error for a value that would fail anyway doesn't justify one, nor does being more idiomatic or robust.

The rule doesn't cover:

- a null check on an optional value
- a value deciding a security or permission question
- a tool runner parsing a model's tool input into the tool's declared type
- reading into an error body that may not be an object, where that read would otherwise throw; the fields read still pass through as-is